**Q: With five different growth-rate estimates, Pitch Agent's pitch-deck skill just averages them for a consensus, doesn't it?**

No, it doesn't take an average. For a consensus on CAGR (compound annual growth rate), the skill's calculation reference, `calculation-standards.md` in Anthropic's anthropics/financial-services repository, excludes the highest and lowest estimates as outliers. It then uses the range of the estimates that remain, which it calls the central cluster. The file's example starts with 10.6%, 16.4%, 17.2%, 19.0% and 22.7%. The low figure of 10.6% and the high figure of 22.7% are dropped, leaving 16.4%, 17.2% and 19.0%. The resulting consensus is 16-19%, or 16-17% as the conservative figure.